The vendor of a Claude-based fitness-coaching app is asked by a gym chain what Anthropic must present before entering the chain's bucket, and whether each visit says why it came. The vendor had planned to answer with a list of role names alone.

Two more conditions belong in the answer. With Enterprise Frontier Safeguards (EFS) and a customer-held Amazon S3 bucket, the transcripts and review roles allow `sts:AssumeRole` only when `sts:ExternalId` is `anthropic-efs:${OrganizationId}:${UserProfileId}`. Without a user profile ID, the required value is `anthropic-efs:${OrganizationId}`.

They also allow `sts:SetSourceIdentity` only with three labels apiece:

- Transcripts role: `anthropic-efs-transcripts`, `anthropic-efs-transcripts-removal`, `anthropic-efs-transcripts-check`
- Review role: `anthropic-efs-review-cases`, `anthropic-efs-review-responses`, `anthropic-efs-review-removal`

That source identity states the job of the Anthropic session, and CloudTrail records it, which gives the gym chain the "why" for each visit.